Hana runs an online plant nursery, and her in-chat catalogue shows broken pictures where the ferns and succulents should be. The photos live on an outside CDN.

Her catalogue is an MCP-app widget, running in a sandboxed iframe inside a host such as claude.ai. The `build-mcp-app` skill in Anthropic's `mcp-server-dev` plugin attributes the breakage to two things: the Content Security Policy (CSP) `img-src` defaults, and the referrer policies that many CDNs use against hotlinking. Together they stop `<img src="https://external-cdn/…">` from loading.

The fix moves the download to the server. The tool handler fetches each image server-side and ships it as a `data:` URL in the tool result payload, so the picture's bytes travel with the result. For any URL that survives un-inlined, the skill advises adding `referrerpolicy="no-referrer"` on the `<img>` as a fallback.